**KitScout plugin: what's inside?**

One connector and three skills, according to its Claude Marketplace listing. The connector is named Kitscout, and it connects to `mcp.kitscout.dev`. The skills are `before-you-build`, `check-my-stack` and `find-agent-tools`. Each skill has its own situation: `before-you-build` is for use before writing code for something new, `check-my-stack` reviews the MCP servers and Claude Code plugins a user has installed, and `find-agent-tools` applies when a user is deciding which tool to use.